**Q: Something odd is happening in my chat app. I call Claude Fable 5 with server-side fallback to Opus 4.8, and on some turns the response's model is `claude-opus-4-8` but there's no fallback block anywhere in the content. I thought every fallback response had one?**

Not every one does. What you're seeing is most likely a sticky-served turn. After an earlier turn in the conversation has fallen back, a later request can be routed directly to the fallback model. The `{"type": "fallback"}` content block exists to mark a boundary where one model handed over to another, and a directly routed turn has no boundary, so no block appears. Detection code that only scans for those blocks will miss these turns. With this beta feature (`server-side-fallback-2026-06-01`, Claude API and Claude Platform on AWS), look in `usage.iterations` for a `"fallback_message"` entry instead.